An `@` sign before a snapshot date, as in `claude-haiku-4-5@20251001`, is how Claude Models on Google Cloud (Google managed) writes the ID of Claude Haiku 4.5. The Anthropic-managed Google Cloud offering puts a hyphen in that position, giving `claude-haiku-4-5-20251001`. Anyone moving to the Google-managed side makes this one-character edit to the model ID whenever the model predates Claude 4.6.